**Resetting the directory after every shell command**

A Bash or PowerShell command that Claude Code runs might change into a subfolder, say to run a build there. If you would rather have every command in the main session followed by a move back to the directory where things began, Claude Code offers an environment variable for it. The one to set is `CLAUDE_BASH_MAINTAIN_PROJECT_WORKING_DIR`, and the return happens after each individual command.